Real-time alerts about sandbox violations on macOS come from tapping into the system's sandbox violation log store. That monitoring is one of four capabilities grouped in a single tool. The other three are controls over local IPC (inter-process communication) sockets through Unix socket restrictions, over which files and directories may be read or written, and over which hosts or domains are reachable by HTTP/HTTPS and other protocols. The tool offering all four is Anthropic Sandbox Runtime, run as `srt`.